Guidance on how a generated clinical trial protocol should be structured, and on what content it should hold, comes from reference templates written as markdown. These are whatever `.md` files sit in the `assets/` directory, and they are found by automatic detection and then applied dynamically. This arrangement belongs to the clinical-trial-protocol skill, which Anthropic publishes in the anthropics/healthcare repository on GitHub and which lists the clinical protocol template among its prerequisites.